**Our scanner for Claude Compliance API transcripts only reads tool call inputs, since that's where outgoing text lives. Could it miss text that Claude sent to a connector?**

Yes. In some organizations, Claude can hand connector text over through a file instead of writing it out in the conversation. In a remote session transcript, the text then normally appears as extra `text` entries at the end of the `tool_result` block. A scanner that looks only at `tool_use` inputs would skip it, so cover both tool inputs and tool results.

This applies to the remote session endpoints, which serve sessions in the cloud. Local session transcripts, for sessions running on users' machines, don't include these entries. Both endpoint families are limited to Claude Enterprise organizations.